**Q: We keep tweaking prompts, hooks and config files in our Claude Code setup. Does the Vouch plugin have anything for gating those changes, or is it limited to prompts?**

The relevant component is vouch-promote, and it reaches well beyond prompts. Vouch's marketplace listing describes its job as "Tournament-gate ANY change to a Claude Code artifact." The candidates that go into it can be prompts, SKILL.md files, subagent definitions, MCP/settings configs, hooks, agent flows or full pipeline.md files, pipeline.md being the file that describes a vouch pipeline's stages. Your prompts, your hooks and any MCP or settings configs all fall within that list.